**Does Anthropic's knowledge-work-plugins repo have anything for putting live Zoom video inside a native Android app?**

It does. The partner-built Zoom plugin in the `anthropics/knowledge-work-plugins` GitHub repository includes a skill named `zoom-video-sdk-android`, stored at `partner-built/zoom-plugin/skills/video-sdk/android/SKILL.md`. It covers the Zoom Video SDK for Android native apps, and its opening instruction reads: "Use this skill when building Android apps with custom real-time video sessions." The Zoom plugin around it is a Claude plugin for planning, building, and debugging Zoom integrations, and this skill is the part of it devoted to the Video SDK on Android.